**A quick look from the terminal**

Omar is on call and gets a message that the morning summary from an automated agent never arrived. He has a shell, an API key and the ID of the agent's setup, and he doesn't want to install a library just to look at it.

One curl command is enough. In the Claude API's Managed Agents beta, the setup is a deployment (an agent bound to an environment, credentials, initial events and an optional schedule), and Get Deployment retrieves it. With `DEPLOYMENT_ID` and `ANTHROPIC_API_KEY` set in his shell, Omar runs:

```bash
curl https://api.anthropic.com/v1/deployments/$DEPLOYMENT_ID \
    -H 'anthropic-version: 2026-10-21' \
    -H 'anthropic-beta: managed-agents-2026-04-01' \
    -H "Authorization: Bearer $ANTHROPIC_API_KEY"
```

The ID goes in the path, the key goes in a bearer `Authorization` header, and the request has no body. He can then read `status` and `schedule` in the JSON response.